**Q: I have several Roam graphs. I assume I can connect just some of them to Claude, give each a different level of access, and undo it later. True?**

That's correct on all three points. With the Roam Research connector, you choose which graphs to connect, and you decide what access level each graph gets. Because the setting is per graph, a graph for a book project and a graph for reading notes don't need to have the same access. These choices aren't permanent either: you can adjust a graph's access or disconnect the graph at any time.